Could well-timed settings changes be cheaper than never changing anything? The operator of a 3D-printing job intake agent on Claude Sonnet 5 reads it that way from Anthropic's August 24, 2026 triage-agent test, where sessions cost $0.75 USD with changes right after the first compaction and $0.81 USD with none.

Caching does not explain that gap. Compaction summarizes history at a token trigger, and the first arm switched effort and added a tool on the request just after it. Its prompt-cache re-write costs were within $0.01 USD of the no-change arm's. The lower total came from two other things: that arm ran at low effort before the switch, while the no-change arm used default effort throughout, and two no-change sessions compacted a second time. The operator can expect this timing to avoid a re-write penalty, not to add a cache discount.